**Q: When a structured output doesn't parse in the Anthropic Ruby SDK, where can I see what went wrong?**

Look at the text block itself. Besides `message.parsed_output`, the Ruby SDK exposes the parsed content through `TextBlock#parsed`. For a request made with `output_config`, pick the last text block out of the message content and call `parsed` on it:

```ruby
text_block = message.content.grep(Anthropic::Models::TextBlock).last
text_block.parsed  # Returns the parsed model instance
```

On success the value is an instance of your `Anthropic::BaseModel` class. If parsing fails, `parsed` contains `{error: "error message"}` in place of the model instance, and that is where you read the failure. Code that uses `parsed` should therefore not assume it always holds a model object, and should check for the error form first.